# Troubleshooting: every refresh for one customer raises `RefreshOnHoldError`

**Applies to:** Anthropic's Python token refresh sample for Linked billing, in the Claude Platform OAuth beta.

**Symptom:** `refresh_connection()` fails on each call for one connection, the record that ties a customer's Claude organization to your user profile. Passing `force=True` changes nothing.

**Why it persists:** The stored `ConnectionTokens` record has `on_hold` set to `True`, which means that the refresh token might have been used. The function raises as soon as it loads such a record and sends no request.

**Diagnose:** Read the record with `load_tokens(connection_id)`, the function that you wrote for your secret store, and check `hold_reason`. The `access_token` and `refresh_token` fields use `field(repr=False)`, so they stay out of the record's repr.

**`hold_reason` is `"invalid_grant"`.** The first refresh response had `"error": "invalid_grant"` in its body, so the function kept the hold and saved that reason. Before linking the customer again, check whether their organization is suspended, and whether every customer failed at the same time, which points to a cause on your side.

**`hold_reason` is `"lost"`.** The function writes `on_hold=True, hold_reason="lost"` before every send. The value stays when the process stopped mid-refresh, when no usable answer came back, or when new tokens couldn't be saved. After a lost answer that you can't recover, link the customer again.

**The original error had `new_tokens` set.** The refresh succeeded and only storage failed. The function tried the write up to 5 times, sleeping `2**attempt` seconds between tries and catching `OSError` as a placeholder for your store's error type. It never repeated the refresh. Write those tokens with `save_tokens(connection_id, error.new_tokens)`, where `error` is the raised exception.